A developer at a freight company wrote instructions that help Claude draft shipping quotes, and keeps rewriting them based on guesses about what might confuse it. Results barely improve. The instructions are packaged as an Agent Skill: a `SKILL.md` file with a name, a description and instructions, plus bundled files that Claude reads as needed. The better way to improve a Skill is to watch how Claude really uses it in practice and revise from that evidence rather than from assumptions. Four signals are worth recording:

- Unexpected exploration paths: files read in an order the author did not anticipate.
- Missed connections: references to important files that Claude does not follow.
- Overreliance on certain sections: the same file read repeatedly.
- Ignored content: a bundled file that Claude never opens.

The developer runs real quote requests, notes which of the four appear, and edits the Skill to address those.